A video editor's automation script receives a link to a recorded training session and is about to download it with a plain request that carries no credentials. The script's author wonders whether the link works like any open web address.

The Zoom plugin's zoom-mcp skill says it does not. When a recording resource returned by the Zoom MCP server includes a direct URL, that URL "is not public by default." The skill's instruction is to fetch it with the same bearer token, meaning the access token already used for the server's calls.

The plugin's README has users export their token before using the bundled servers:

```bash
export ZOOM_MCP_ACCESS_TOKEN="your_zoom_user_oauth_access_token"
```

The fix is to have the download step send the token that retrieved the recording resource, rather than requesting the URL anonymously.